**I keep tweaking my Claude prompts and eyeballing the outputs, and honestly I can't tell whether they're getting better. Does Anthropic teach a more systematic way to check?**

Look at the "Prompt evaluation" module in Claude Academy's "Building with the Claude API" course. After an introductory lesson on prompt evaluation, it walks through a typical eval workflow ("eval" is short for evaluation). Separate lessons then cover generating test datasets and running the eval. Grading gets two lessons, one for each approach: model-based grading and code-based grading. A quiz on prompt evaluation ends the module. It is the second module of the course, placed directly ahead of the one on prompt engineering techniques.